A user who has only a rent roll, only a T12 (trailing twelve-month operating statement), or the two together can still have Claude set up a property as a Radix deal. An offering memorandum (OM), flyer, broker teaser, broker email or property website serves as a starting point too. Whatever the user supplies about the property is used to create the deal and fill it in, and the skill responsible is `create-deal-from-docs`, part of the Radix Underwriting plugin.